When a one-on-one message to Claude gets no reply, the next step is to contact the admin. Two conditions govern this kind of conversation: it runs on the person's own Claude account in the organization, and an Owner is able to disable it for all members. Both apply to direct messages with Claude Tag.